# Troubleshooting a Monday follow-up sweep in Claude Tag

These entries apply to a personal Slack channel shared only with Claude Tag (Claude in Slack), where a routine, or scheduled task, posts each Monday with the commitments you have not finished and keeps listing each one until you mark it ✅.

**Something I promised elsewhere is not on the list.** The sweep lists commitments found in your own channel. When you agree to a task in a different channel, bring it in by forwarding that message or by writing a brief note about what you owe.

**An item I finished keeps coming back.** Mark it with a ✅ reaction, which removes it from the list. Whatever is still open reappears the next Monday.

**Claude has nothing to check an item against.** If the work sits somewhere reachable through the channel's connections, such as a pull request awaiting your review, add its link to the commitment. A sweep prompt that says "Check anything linked before calling it done" relies on that link. An admin can add a connection the channel lacks, like GitHub or the issue tracker.

**No post arrived on Monday.** Check whether you asked Claude to pause the channel's scheduled posts before time off. That pause covers the channel's own routines, including the Monday sweep and a Friday digest if you have one, so posts do not pile up unread while you are out.

**The sweep resumed while I was away.** Standing work is not locked to its creator. Anyone in the channel can list, edit, or disable it, so a teammate covering for you may have switched a paused routine on early because the coverage called for it.